A code review at a pet-insurance quoting startup turned up four complaints about one script that talks to the Claude API through `curl`. The JSON bodies are assembled by hand, file text is spliced in with fragile quoting, responses need a second program to pick out fields, and a loop walks through list results page by page.

The `ant` CLI, the command-line tool for the Claude API, answers each complaint:

1. Request bodies are built from typed flags such as `--model` and `--max-tokens`, or from YAML on stdin, in place of hand-written JSON.
2. An `@path` reference inlines a file's contents into a string field.
3. The built-in `--transform` query extracts fields from a response, so a separate tool such as `jq` is unnecessary.
4. List endpoints are paginated automatically.

Rewriting the script around `ant` subcommands removes the quoting code, the extra program and the paging loop.